SVG Logo & Icon Maker, a plugin in the Claude marketplace for getting logos, icons, badges and labels as files, includes two components. The first is Pagespool for Inkscape, which connects to api.pagespool.com. The second is named svg-export and is meant for use before drawing or converting an SVG that has to become a PNG, PDF or EPS file.